**Analyst's note: why a count of remote sessions is not a count of work**

The Compliance API's remote session list (`GET /v1/compliance/apps/sessions/remote`, for Claude Enterprise organizations) returns one record per cloud session. Turning those records into activity figures goes wrong in predictable places.

*Scheduled runs are undercounted.* When a Cowork scheduled task runs in the cloud, it may continue an existing session and add no new record. That session retains its original `created_at` and its original `scheduled_task_id`, so a chart of runs per day built on `created_at` places the activity on the day the session began.

*Grouping by task is partial.* `scheduled_task_id`, prefixed `trig_`, points to the task whose run started the session, and the task may be gone by now. A `null` means only that no task is recorded; one may still have started or run in the session. The grouping must happen in your own code, since the list offers no filter on this field, and the groups can be labeled only by ID, since sessions carry neither task names nor schedules.

*Chats are counted twice.* A chat in the unified Claude experience is best retrieved with the chat endpoints (Get chat messages), which include the portion that ran in the cloud. The sessions it continues in are listed again as `cowork_remote`. Adding chat totals to remote session totals repeats most of that work. The records themselves should both stay, as each can contain something the other does not.

*Attachments are invisible on the session side.* In those `cowork_remote` sessions, user messages omit attached files and long pasted text, usually without any hint. A tally of attachments has to come from the chat's `files`.